Staleness is the check in Claude Platform's eval health checklist for cases that depend on live facts, such as prices, dates, API responses or library versions. It asks when the gold answers, the reference answers that outputs are graded against, were last verified. The concern is that a stale answer key causes the evaluation suite (the eval) to mark an answer wrong even though that answer is currently correct.